**Claude Mythos 5.2 pricing**

Claude Mythos 5.2 (`claude-mythos-5-2`), available to organizations verified through Anthropic's verification programs, costs $8 USD per million input tokens and $40 USD per million output tokens. Its prompt cache reads are $0.20 USD per million tokens. Claude Mythos 5 is more expensive on each count, at $10 USD for input, $50 USD for output and $1 USD for cache reads per million tokens.